Kenji is prototyping a computer vision tool that analyzes what participants show on camera. His Windows bot joins the call, but not a single video frame reaches his code.

The Zoom plugin's troubleshooting guide for the Zoom Meeting SDK on Windows describes two symptoms of raw video not being received: `onRawDataFrameReceived()` never fires, or `onRawDataStatusChanged()` fires but no frames follow. Its checklist has five items:

1. `StartRawRecording()` was called after joining the meeting.
2. The app subscribed to video streams with `Subscribe(userId, Raw_Video_On)`.
3. The `IZoomSDKRendererDelegate` interface is implemented correctly.
4. The raw data helper was created with `CreateRawdataRenderer()`.
5. The renderer delegate was set with `setRawDataResolution(...)` and `subscribe(...)`.

Joining alone is not the whole sequence, so Kenji goes through his code to confirm that recording was started after the join and that each of the other steps is present.